**An empty lookup for a session that just ended**

Your `kubectl` stop commands can match nothing when a self-hosted Claude Managed Agents session ended some minutes ago. That empty result doesn't prove the code is gone: while the pod shows `Terminating` on a `Ready` node, its code can continue for as long as 6 minutes. Deleting again isn't a dependable shortcut, and adding `--force` only removes the pod from view. Decide about copying the session's files first, as `/workspace` can vanish with the pod. The component that removed the sandbox is the dispatcher, which also starts sandboxes on Kubernetes.